Two workspaces on Claude Platform on AWS need to encrypt and decrypt with the same customer-managed encryption key (CMEK), and the rest of the AWS account's workspaces should not. One of the two has the key attached today. The fix in the AWS KMS key policy is to put both compartment IDs, the already attached workspace's included, in the array for `kms:EncryptionContext:anthropic:compartment_uuid` under `StringEquals`. Should the goal later become account-wide use, delete the `StringEquals` entry and retain `ArnLike`.